An inline correlation matrix is a chart that the Claude app builds inside the conversation after a user uploads a CSV and asks what the data shows. The matrix is a clickable grid with a cell for every pair of variables, showing how strongly the two relate. Below the grid, Claude flags the patterns worth a second look. It suits someone who has data and wants to see what is in it before committing to a reading. The feature works on web or desktop at claude.ai, and the flags are a starting point that still needs checking.